`unknown_error` is one of the values that `error.type` can take on a failed deployment run in Claude Managed Agents (beta header `managed-agents-2026-04-01`). A deployment run is the record of one trigger attempt by a scheduled deployment, and its `error.type` explains why session creation was rejected. Other values include `session_rate_limited_error` and four that concern referenced resources: `environment_archived_error`, `agent_archived_error`, `vault_not_found_error` and `vault_archived_error`.